A spreadsheet at a ride-sharing startup lists each Claude API key next to a hand-typed end date. Someone forgets to update a row now and then, so the platform engineer no longer trusts it when planning key replacements.

The Admin API holds the actual dates. When key expiration arrived on July 8, 2026, List API Keys started reporting each key's expiration in the `expires_at` field. The engineer can replace the spreadsheet with a scheduled script that calls List API Keys, reads `expires_at` for every key, and posts the ones nearing their end to the team's chat.

Expirations are chosen when a key is created in the Claude Console, as a preset, a custom duration, or **Never**; keys that already existed at the release were unaffected. The script also covers short-lived keys, since Anthropic's advance email to the creator applies to keys with a lifetime of at least 7 days.